Suppose one module fetches data from a weather service with `httpx`, and another builds an `httpx` object and passes it to the Claude API client. In an upgrade of the `anthropic` Python SDK from 0.x to 1.x, only the second is affected, because the SDK switched its HTTP layer to the fork `httpx2`. The weather module is left alone. Both turn up in the same search, so each match has to be read. The strings that find them are:

```
import httpx
from httpx
```